Every day at eight, a customer support supervisor named Kwame sets a phone alarm reminding himself to skim four channels and note what needs him. The notes are for his own use, and the team has no need to see them.

Claude Tag handles this with routines, which are pieces of scheduled work that Claude carries out. A routine set up in a direct message (DM) with Claude posts to you alone, and a morning brief is a typical example.

Kwame opens a DM with Claude and names the channels where his work happens. He then sends one message saying when the brief should arrive, what to watch, and what to bring back. From then on the brief arrives in his DM, which is not visible to any channel, and the phone alarm is no longer needed.